The pilot is finished: a city library tried an agent for sorting donated books over one semester and has decided not to continue. The developer's workaround was to prefix the name in a local config file with "OLD", but the agent itself is persistent and was never retired. A closing report also needs the moment of retirement.

Claude Managed Agents has an archive call for this. In the Ruby SDK, `client.beta.agents.archive` takes the agent's ID and archives it, and the returned object carries the time of archiving in `archived_at`:

```ruby
archived = client.beta.agents.archive(agent.id)
puts "Archived at: #{archived.archived_at.iso8601}"
```

The argument is the ID originally returned by `client.beta.agents.create`, so the stored value works as well as `agent.id`. Calling `iso8601` on `archived_at` yields a timestamp string that the library can paste into its report.